The Tab key in the text of a Claude Docs doc behaves as in a word processor: it indents a list item, moves to the next table cell, or moves between the title and the body. It doesn't leave the text. To leave, press Escape, and press it again if the first press only closed the formatting toolbar or another pop-up. Focus normally lands on the doc tabs button at the start of the doc's toolbar (doc tabs are a doc's notebook-like sections). Continuing to press Escape reaches the artifact panel.